**Q: I've always tested MCP servers by plugging them into my actual application. Is the MCP Inspector worth switching to, or is it only for toy projects?**

It matters more as the project grows. The MCP Inspector, built into the Python MCP SDK and started with `mcp dev mcp_server.py`, removes the need to wire your server into a full application just to check basic functionality. You call tools directly from the browser and see their success status and returned data, which makes development much faster and more reliable. As you build more complex MCP servers, the inspector becomes essential. The current `mcp dev` launches version 2 of it, which requires Node.js 22.19 or later.